**I'm auditing model names in some legacy scripts: Claude 1, Claude Instant, Claude 2, Claude 2.1, Claude Sonnet 3. What was announced for each, and when?**

They fall into two groups. Anthropic retired the Claude 1 and Claude Instant models on November 6, 2024; for Claude 1, that followed a deprecation announcement on September 4, 2024. The other three on your list, Claude 2, Claude 2.1 and Claude Sonnet 3, had their deprecation announced on January 21, 2025. Every script in your audit therefore points at a model that was either retired or deprecated by early 2025, so plan to move all of them. The Claude API's Models API can query which models are available to replace them.